`GET /v1/compliance/activities` without an excluding filter already delivers Security posture activities, so an existing Compliance API integration has two things left to review.

- **Unrecognized values:** confirm that the handler passes through any `type` or field value it does not know, such as `org_security_control_attestation_updated`.
- **Late activities:** confirm that the schedule re-reads the past. A job that asks only for newer activities misses one that becomes queryable late, so add a 4-hour re-read on each run and a 15-day re-read daily.